A developer whose company runs Claude through Amazon Bedrock might guess that the Anthropic Python SDK needs its `aws` add-on, since Bedrock is an Amazon service. That guess picks the wrong one: `anthropic[aws]` is meant for Claude Platform on AWS, which the SDK treats as its own integration. Bedrock support is named after the service itself, and this command installs it:

```bash
pip install "anthropic[bedrock]"
```